**Q: I've been setting a timer for each cached MCP result so it refreshes in the background the moment its lifetime runs out. Seemed like the obvious design. Anything wrong with it?**

That pattern is discouraged. Version 2026-07-28 of the Model Context Protocol (MCP) specification says clients SHOULD NOT treat the time-to-live, `ttlMs`, as a polling interval that triggers automatic background refetches. The intended approach is on demand: when your client needs the data, it checks whether the cached response is still fresh and re-fetches only if it is stale. An expired entry that nobody needs can sit untouched.

If you decide to poll anyway, there is a hard requirement. Implementations that poll MUST apply jitter and backoff, so a fixed timer set to `ttlMs` doesn't comply.